A logistics firm has set network rules for Claude at several scopes: one Slack channel, a workspace and the whole company. The developer of its admin dashboard needs to show which rule decides a given request.

In Claude Tag (its API is in beta for Claude Enterprise organizations), the rules are domain entries and credentials held in Bundles. For an environment hosted by Anthropic, Agent Proxy, which these requests pass through, looks at four levels in sequence:

1. Bundles on the Slack channel, including those applied by a claude.ai rule that covers many channels.
2. Bundles on the workspace that the channel belongs to.
3. Bundles on the Slack defaults, which span every workspace.
4. Bundles attached more widely, for example to the organization.

The check ends at the first level holding a domain entry or Bundle credential that matches the request. The dashboard should walk the levels in that order.